A provisioning script for a recruiting platform creates a Claude workspace per product line and connects each to the company's Google Cloud Storage bucket. One morning the connect step starts returning 400, and the developer wants to tell from the response whether someone touched the bucket's encryption.

The Admin API attach request for customer-owned storage in Enterprise Frontier Safeguards (a Claude Platform beta) reports this case in two fields:

- `error.details.error_code` is `storage_verification_failed`.
- `error.details.failed_checks` contains an `encryption` check.

Anthropic returns that 400 error when the bucket's default key isn't the one it had at activation, a comparison made on every attach to a workspace. The developer's fix is to set the key back by applying the setup again from the same folder with the same values, confirming the plan destroys nothing, and resending the attach request.